**Claude Tag connectors attached by an admin**

Claude Tag connectors are the connectors an admin attaches to a Slack channel. They keep working alongside personal connectors, which are tools on an individual's claude.ai account. Each Claude Tag connector uses the account the admin set up for Claude in that service, so everyone in the channel gets identical access. Claude reaches whatever that account can reach, regardless of who asks.